**Seeing how a prompt performs across many scenarios**

To learn how a prompt for Claude holds up in different situations, a developer gathers a set of example inputs, merges each one with the prompt, sends every combination to Claude, and examines what comes back. Each example input is a test case. The whole set of test cases is the evaluation dataset, the term used in Claude Academy's "Claude with Amazon Bedrock" course for the inputs that drive a prompt evaluation.